**Q: I'm assuming the dd-checklist skill files insurance and real estate under legal diligence. Can you confirm?**

It doesn't; both sit under operational diligence. The `dd-checklist` skill, from the private-equity plugin in Anthropic's anthropics/financial-services repository, splits the two workstreams as follows.

Legal Due Diligence covers corporate structure and org chart, material contracts (customer, supplier, partnership), litigation history and pending claims, IP portfolio and protection, regulatory compliance, and employment agreements and non-competes.

Operational Due Diligence covers management team assessment, organizational structure and key person risk, IT systems and infrastructure, supply chain and vendor dependencies, facilities and real estate, and insurance coverage.